An `invalid_request_error` that mentions "many-image requests" is the Claude API's response to an image that breaks the stricter dimension limit for large batches. That limit takes effect when one request contains more than 20 images, and it applies to every image in the request. The message states the current limit in pixels. Two fixes work on all platforms: resize each image so neither dimension exceeds 3,000 px, or send 20 or fewer image and document blocks.